A security automation platform at a bank sends raw HTTP requests from its workflow builder. A new step meant to log an employee out of Claude on all devices returns 400, even though the Enterprise Admin API key has `write:members`.

One thing to check is the beta header. In the Claude Enterprise Admin API, `POST /v1/organizations/users/{user_id}/sign_out` is in beta, and every request to it must include:

```
anthropic-beta: admin-user-sign-out-2026-10-08
```

Without it the response is a 400 whose message names the required value, so the error body shows whether this is the cause. The usual `anthropic-version` header is still sent as well.

Callers using the SDK or the `ant` command-line tool get the beta header added for them. If an installed version of either lacks the sign-out endpoint, the request can be sent over HTTP with the header set by hand.